**My Claude Code plugin sits at the marketplace root and runs a script from a git submodule. A wrapper script assembles the path at runtime. Is that OK?**

Write the path out instead. To decide whether a plugin at the marketplace root needs the repository's submodules, Claude Code reads the paths in the plugin's hook or server configuration. It can't see a path that a script builds while it runs. Spell out the file's path in the hook or server configuration, like this:

```
${CLAUDE_PLUGIN_ROOT}/vendor/tool/run.sh
```

Once a root-level plugin's file refers to a path inside any submodule, Claude Code fetches every submodule in the repository when someone adds the marketplace. This submodule handling requires Claude Code v2.1.295 or later.